**Verification keeps failing on an older Azure key that I pointed Claude at. The role assignment looks right. What else could be missing?**

Look at the key's tags. Claude's customer-managed encryption keys (CMEK) feature requires an organization tag on the Azure Key Vault key, `anthropic-org-<ORGANIZATION_UUID>=true`, and verification fails when it's absent. `<ORGANIZATION_UUID>` is your Anthropic organization ID in lowercase, the UUID without the `org_` prefix.

Using a key that already existed is allowed, provided it carries that tag and is a supported type. The supported types are 256-bit hardware-protected AES (`oct-HSM`, Premium vault), hardware-protected RSA of 3072 bits or larger (`RSA-HSM`, Premium vault), and software-protected RSA of 3072 bits or larger (`RSA`, Standard or Premium vault). Check both the tag and the type before you retry.